Client-side fallback, the Claude SDK middleware that retries a refused request on another model, has beta status. Its middleware handles calls to the SDK's beta Messages methods. In the Python SDK these include `client.beta.messages.create` for an ordinary request and `client.beta.messages.stream` for a streamed one.

```python
from anthropic import Anthropic, BetaRefusalFallbackMiddleware

client = Anthropic(
    middleware=[BetaRefusalFallbackMiddleware([{"model": "claude-opus-4-8"}])],
)

response = client.beta.messages.create(
    model="claude-opus-5-5",
    max_tokens=1024,
    messages=[{"role": "user", "content": "How do I prevent buffer overflows in C?"}],
)
```